`APIStatusError.response` and `APIConnectionError.request` hold `httpx2` objects in `anthropic` Python SDK 1.x, where `httpx2` is the maintained fork that replaced `httpx`. The same change applies to `.http_response`, `.headers` and `.url` on both raw and streaming responses, and to the `request` and `response` arguments passed to event hooks on your `http_client`. Their attributes match the old `httpx` types exactly, so code that only reads attributes keeps working.